A technical writer is preparing an internal inventory of her company's Claude Managed Agents. For each agent, she wants a table of every setting that Terraform can read for the tool that fetches web URLs, and she needs the column names and types.

The Anthropic Terraform provider, currently in public beta, exposes these through its `anthropic_beta_agent` data source. The object `tools.agent_toolset_20260401.configs.web_fetch` has six read-only attributes:

- `allowed_domains` (List of String)
- `blocked_domains` (List of String)
- `enabled` (Boolean)
- `max_content_tokens` (Number)
- `permission_policy`, a nested object holding the permission policy for tool execution
- `url_sources`, a nested object saying which sources contribute URLs that the tool may fetch

Her table for `web_fetch` needs six columns, whereas the `grep` and `read` configs have only `enabled` and `permission_policy`. The provider may introduce breaking changes during the beta.